An architecture studio wrote a C# agent that renames and exports drawing sheets inside a desktop drafting program. After the team declared the `computer_toolset_20260801` toolset for computer use on Claude Opus 5.6, the dispatcher could no longer tell what Claude wanted, because it still looked in `input.action`.

With this toolset, the action lives elsewhere. Each `tool_use` block, the piece of a response in which Claude requests an action, states that action in its `name` field. The C# and Go SDKs spell the field `Name`, so the studio's dispatcher should switch on that value.

Results need one addition as well. Every result sent back must echo the `toolset_name` of the block it answers. The spelling depends on the language: `ToolsetName` in C# and Go, and `toolsetName` in Java and PHP. The studio's code copies it from each block onto the matching result.